A yoga instructor plugs in a headset just before class, while one student has refused camera access. The studio's developer wants the app to react to both situations.

Two device events in the Zoom Video SDK for Web cover them. `device-change` fires when devices are added or removed, and it passes no payload, so the handler takes no arguments. `device-permission-change` fires when device permissions change. Its `name` is `'microphone'` or `'camera'`, and its `state` is `'granted'`, `'denied'` or `'prompt'`.

```typescript
client.on('device-change', () => {});

client.on('device-permission-change', (payload: {
  name: 'microphone' | 'camera';
  state: 'granted' | 'denied' | 'prompt';
}) => {
  if (payload.name === 'camera' && payload.state === 'denied') {
    console.log('Camera permission denied');
  }
});
```

The Zoom plugin, a partner-built Claude plugin in the anthropics/knowledge-work-plugins repository, lists both in its events reference.